**Q: Old habit: one API key pasted everywhere, laptop and build server alike. Is that still what Anthropic suggests for Claude Managed Agents?**

The recommendation depends on where the code runs. On your own machine during local development, install the `ant` CLI, Anthropic's command-line tool, and sign in:

```bash
ant auth login
```

For code that runs in CI, or on a server that has an identity provider, set up Workload Identity Federation in place of the CLI sign-in. An API key in `ANTHROPIC_API_KEY` is still an available option for the Managed Agents beta on the Claude API, but the CLI sign-in is the one recommended for local work.